`ant profile set base_url` changes the base URL saved in an `ant` CLI profile. It belongs in the setup of an admin profile for Anthropic's Admin API because a profile that already exists keeps the base URL of its first login. Run it after the `org:admin` login so the `admin` profile points at `https://api.anthropic.com`:

```bash
ant auth login --profile admin --scope "org:admin" --base-url https://api.anthropic.com
ant profile set base_url https://api.anthropic.com --profile admin
```